Booking a fixed-price home job in the UK through Claude involves three things: the user's details are collected, suitable time slots are gathered, and the user is handed off to secure payment. Claude can lead a person through the whole sequence for a Checkatrade Express job, meaning a fixed-price option for common, straightforward work. The capability comes from the Checkatrade plugin.